**A Note to a New Teammate Starting on Our Claude API Tools**

Welcome to the ticketing team. Your first task is adding a seat lookup to our concert assistant, so here is how we approach tools, the functions we describe to Claude through the Claude API and run on its behalf.

We follow six recommended practices: write detailed descriptions, choose specific names, validate inputs before executing, report errors gracefully with informative messages, hold the number of tools down, and test the interactions under varied scenarios. You will meet all six eventually, but a few matter on day one.

Start with the definition. A good one pairs a precise name with a thorough description. The standard illustration is preferring `get_current_weather` to `weather`, and by the same logic your tool should be `find_available_seats` and not `seats`.

Spend real time on the description. It is the text Claude depends on to understand when the tool fits and how to call it, so say both. Something like this works: "Find unsold seats for one concert. Call this when a customer asks what is still available. Requires the event id." Be prescriptive about the moment to call it, and do not stop at stating what it does.

Then write the handler as though the input might be wrong. Whatever Claude generates for the call gets validated before anything executes, every time, with no exceptions for tools that look harmless. For your lookup, confirm that the event id refers to a real concert and that the requested quantity is a positive whole number before you query the seating map.